Short on disk space, a materials engineer spots a large hidden folder named `.claude-science` in her home directory. She figures her account holds a copy, so she could safely delete it.

That folder (`~/.claude-science`, or `%USERPROFILE%\.claude-science` on Windows) is the data folder of the Claude Science desktop app, and the app can't get it back from her Claude account. Deleting it removes all projects, artifacts, conversation history, environments, and settings, and signs her out.

It also removes the work she could add to Claude. That matters because the desktop app has closed (standalone access ended December 16, 2026, or January 8, 2027 for Enterprise) and Claude Science is now in Claude. The safe order is to add her work at claude.ai/move-claude-science, copy any other files she wants to keep, and only then delete the folder.